**Q: I ran my eval once and got a baseline score. Good enough to kick off `/claude-api hillclimb`?**

One run is not enough. Repeat the baseline before the search makes its first change. In Anthropic's measurements on tau2-bench retail with earlier models, identical runs of the same starting configuration came out several tasks apart with nothing altered between them. A single score gives no sense of that spread. The Claude API skill's `hillclimb` search has an adoption gate, the check that decides whether a change is kept, and the repeated baseline runs give that gate a noise bar to compare against. Pair the repeats with a held-out split of tasks that the search never reads, since those two settings determine whether the answer can be trusted.